**We use a vendor's product that runs on Claude, and they mentioned zero data retention with something called EFS. I assumed that meant giving up the top models, or going without any safety checks. Is that how it works?**

Neither assumption matches Anthropic's description. EFS stands for Enterprise Frontier Safeguards, and zero data retention (ZDR) with EFS is something a company building on Claude can offer to its eligible customers. According to Anthropic's December 17, 2026 beta announcement, those customers can reach Anthropic's most capable models from inside the company's products while having ZDR. Automated safety monitoring comes with the arrangement, and Anthropic says its purpose is to help detect sophisticated misuse. Whether this applies to you depends on being one of your vendor's eligible customers.